A co-teacher who supports struggling readers is worried about a long historical letter at the center of next week's lesson. She asks whether her group should get a different, easier document altogether.

The default in Anthropic's `k12-lesson-differentiation` skill points the other way. Its social studies reference, under rule R6, tells Claude to use the same primary source or sources across the below, at and above tiers by default, in keeping with the principle that only the supports differ between levels.

One adjustment is allowed. Source complexity may be changed for the Below tier, for example by providing an annotated excerpt instead of the full document, but only if the core analytical task is fully preserved. Her group could therefore read an annotated excerpt of the same letter, provided they still carry out the same analysis as their classmates. If the shortened version removed that analysis, the adjustment would not be permitted.